A wine-shop assistant reads producer websites and looks at label photos that customers send from their phones. Fetched pages arrive full of menus, footers and cookie notices, and the photos are far larger than a label needs. The developer has started writing an HTML scrubber by hand.

The Claude API has an input-trimming lever for each problem. For web pages, dynamic filtering in the web fetch tool keeps boilerplate out of fetched pages. For pictures, image resizing right-sizes vision inputs.

Both levers aim at tokens that never influence the answer, and trimming such tokens rarely costs output quality. Because token-trimming levers interact with the prompt cache and with each other, the developer should compare total cost before and after each change and use cache diagnostics to confirm that the cached prefix survives.